**Q: Can Claude Desktop on 3P check that the marketplace it fetches is actually the one I meant, by name?**

It can. Add `expectedName` to the entry in `allowedPluginMarketplaces`, the managed-configuration key that lists plugin marketplaces for Claude Desktop's Plugins page (available since version 1.17377.1). The field is a string, and Claude Desktop on 3P compares it with the name in the marketplace's manifest. If the manifest name differs, the marketplace is rejected.

```json
{
  "source": "git",
  "url": "https://git.example.com/acme/plugins.git",
  "expectedName": "acme-plugins"
}
```

The field has a second use: when you move a marketplace to a new address, setting it to the old manifest name normally keeps same-named plugins installed.